**Checking whether an organization qualifies before building**

Hana, a freelance integration consultant, has three clients who each want a dashboard showing details of a plugin marketplace. One is a game studio with a Claude Console account, one is a retailer on Claude Enterprise, and one is a Claude Enterprise customer that has HIPAA readiness enabled. She needs to know which jobs she can quote.

The dashboard would rely on the Claude API's Plugins API, specifically Get Plugin Marketplace (`GET /v1/organizations/plugin_marketplaces/{marketplace_id}`). That API is available only to Claude Enterprise organizations, with two stated exclusions: Claude Platform (Claude Console) organizations and organizations with HIPAA readiness enabled.

Only the retailer qualifies. The game studio is ruled out because it is a Claude Console organization, and the third client is ruled out by HIPAA readiness even though it is on Claude Enterprise.